Claude is available on three kinds of platform. On the web, claude.ai lets a person chat with Claude in a browser. Claude Desktop is the application for Mac or Windows, and it is downloaded from claude.ai/download. For phones and other mobile devices, there are Claude apps to download for iOS or Android.